**Our Claude Code plugin marketplace lives inside a huge monorepo, and adding it ends in `Git clone timed out after 120s`. Can I make it check out only the folders that matter?**

You can, with the `--sparse` flag. When you add a marketplace (a catalog Claude Code installs plugins from), the flag restricts the checkout to the directories you list:

```shell
claude plugin marketplace add <source> --sparse <paths>
```

Replace `<source>` with the marketplace's source and `<paths>` with the directories to include. This is the monorepo remedy for the default 120-second clone limit. You can also raise the limit itself by setting `CLAUDE_CODE_PLUGIN_GIT_TIMEOUT_MS`, in milliseconds, and retrying in the same shell.